Between a `grep` call and a following `edit` call, an agent may need to think about what the search returned before it changes a file. On the Claude API, thinking in those intervals between tool calls arrives automatically as part of one request setting, on models where that setting is supported. It is adaptive thinking, written `thinking: {type: "adaptive"}`, the same setting under which Claude decides when and how much to think.